Pasting a case, or saying "what's the holding in", "case brief" or "brief [case]", is the intended cue for one skill in the Claude marketplace's Law Student plugin. That skill produces a brief laid out in whatever format the student prefers. A student in drill-me mode, the learning style that the plugin sets against explain-to-me, has to state the case's holding, meaning the court's ruling, first. The skill that works this way is `case-brief`.